**Nightly export died on HTTP 503 while paging chats. We don't even read the tags field, so why would tags be involved?**

List chats and Get chat messages in the Claude Enterprise Compliance API return each chat's `tags` object, the key-to-value labels such as a cost code that users set, whether or not your code looks at it. If the API can't read a chat's tags, the request returns a 503 error, so unreadable tags are one possible cause of your failure.

On List chats the effect is wider than the one chat: a single chat with unreadable tags fails the whole page of results, and you get none of the chats on it. Retry the request with backoff, handling it as you would a 500 Internal Server Error, rather than ending the job.